**`agents`, `plugins` and `sandbox` (Claude Agent SDK for Python)**

These three `ClaudeAgentOptions` fields configure a session from code. `agents`, typed `dict[str, AgentDefinition] | None` with default `None`, holds programmatically defined subagents. `plugins`, typed `list[SdkPluginConfig]` with default `[]`, loads custom plugins from local paths. `sandbox`, typed `SandboxSettings | None` with default `None`, configures sandbox behavior programmatically.

```python
from claude_agent_sdk import ClaudeAgentOptions

options = ClaudeAgentOptions(
    agents={"reviewer": reviewer_definition},  # an AgentDefinition
    plugins=[local_plugin],                    # an SdkPluginConfig
    sandbox=sandbox_settings,                  # a SandboxSettings
)
```